A 600-second Anthropic access token with the `workspace:developer` scope, issued for a service account and a chosen workspace, is what an Azure managed identity receives under the configuration below. The Microsoft Entra token it presents must carry the listed audience (for v2.0 tokens, the audience app registration's client ID), object ID and tenant ID.

```json
{"name": "azure-inference-worker", "issuer_id": "fdis_...",
 "match": {"audience": "<APP_ID>", "claims": {"oid": "<object ID>", "tid": "<TENANT_ID>"}},
 "target": {"type": "service_account", "service_account_id": "svac_..."},
 "workspace_id": "wrkspc_...", "oauth_scope": "workspace:developer",
 "token_lifetime_seconds": 600}
```

In Workload Identity Federation for the Claude API, this object is called a federation rule.